**Finding recent uploads, then older ones**

The most recent uploads are the easiest to reach in the Claude Files API, because listings put the newest files first. Older files may lie beyond the first page: a request yields up to 20 files unless `limit` says otherwise, and never more than 1,000. Each following page is fetched by passing the response's `next_page` cursor as `page`. The Python SDK method for listing is `client.files.list()`:

```python
files = client.files.list()
```

It gives back page one, and auto-pagination helpers in the SDK cover later pages.